**We don't use Shopify. Is the social-content-engine skill still usable?**

Yes. Without Shopify connected, the social-content-engine skill from Anthropic's small-business plugin works from the owner's photo folder plus whatever the brief says. The skill's reference describes this fallback as a complete path. Its cost is a photo upload and a price typed by hand, the work a Shopify connection would otherwise remove. One condition comes attached: that typed price has to be confirmed out loud with the owner before anything publishes.